`mcp__claude_ai_Apollo_MCP__apollo_people_bulk_match` is the enrichment tool in the Apollo plugin's `sequence-load` skill, which loads leads into an Apollo.io outreach sequence. The skill applies it to leads the user has approved, in batches of up to 10 per call, and supplies these inputs:

```
first_name, last_name, domain   (for each person)
reveal_personal_emails: true
```

The enriched people are afterwards turned into Apollo contacts within the same step of the skill.